A developer's agent works inside a collaborative whiteboard app on an approved domain. After he started checking live socket connections against his site rules, the whiteboard stopped syncing, even though the host is on the list.

He uses the browser toolset, in beta in the Anthropic Python and TypeScript SDKs, and reuses the example URL check `is_allowed()` (`isAllowed()` in TypeScript). That example allows only `about:blank` plus listed hosts over `http` and `https`, so it refuses every `ws://` and `wss://` URL. Before passing it a WebSocket URL, he needs to change `ws://` to `http://` and `wss://` to `https://`:

```python
def websocket_allowed(url: str) -> bool:
    if url.startswith("wss://"):
        url = "https://" + url[len("wss://"):]
    elif url.startswith("ws://"):
        url = "http://" + url[len("ws://"):]
    return is_allowed(url)
```

The call belongs in a hook that sees WebSocket handshakes, because a request hook like Playwright's `context.route` does not.